**Caching skill files: yes or no?**

*Do I have to refetch an MCP skill's files every time the model reads them?*

You don't. SEP-2640, the MCP Skills Extension proposal (created 2026-04-23, status Final), says hosts SHOULD cache the skill files they retrieve. The SHA-256 digests in the skill entry's `resources` array make the cache cheap to validate. When a cached file's digest matches the current entry, the host can serve it without fetching again. When it doesn't match, the host must fetch the file again. One caution applies: a cached copy is only as trustworthy as the host's certainty that its bytes have not changed since they were verified, which matters for a cache kept on disk.